An online furniture shop uses an agent to write product descriptions, one session per catalog batch. The developer is used to thinking of API calls as one-off exchanges, and he assumes that each conversation vanishes once the agent stops working. His job code therefore has no cleanup step.

Claude Managed Agents, in beta under the `managed-agents-2026-04-01` header, works differently. A session is a stateful resource, and its transcript persists until the developer deletes it. If the shop wants old batch transcripts gone, deleting them has to be part of its own routine.

That state is also useful. With an outcome, meaning a defined end result that a grader checks against a rubric, the session retains the history after the final evaluation. He can continue it as a conversation, or send a new `user.define_outcome` event to start the next outcome.